Signature and JWT mistakes in an Android app that uses the Zoom Meeting SDK are routed to two resources in the partner-built Zoom plugin for Claude: the plugin's OAuth skill and the Meeting SDK signature playbook, `signature-playbook.md`. The instruction to Claude reads: "For signature/JWT mistakes, chain with [../../oauth/SKILL.md] and [../references/signature-playbook.md]." It is one of the routing notes in the `zoom-meeting-sdk-android` skill, found in Anthropic's GitHub repository `anthropics/knowledge-work-plugins`.